**`"omitted"` by model family**

`"omitted"` is the `thinking.display` value that leaves thinking blocks empty, and these Claude API models use it by default:

- Claude Fable 5, 5.1 and 5.2
- Claude Mythos Preview, Mythos 5, 5.1 and 5.2
- Claude Opus 4.7, 4.8, 5, 5.5 and 5.6
- Claude Sonnet 5, 5.5 and 5.6
- Claude Haiku 5.5

A request to any of them must name another `display` value to receive thinking text.